**Advanced file analysis in Chat** is the feature that Claude needs in Chat to open Word, Excel and PowerPoint files included in a skill, in Claude Desktop for Claude for Government. Part of the feature downloads in the background. For that reason, if Claude says it can't open one of these files, try again a few minutes later. If Claude still can't open it, ask your administrator.